**Question:** Can I link traces to the Claude API without shipping my OpenTelemetry baggage along with them?

**Answer:** Yes, by choosing which propagators you register. A propagator is the OpenTelemetry component that writes trace information into request headers, and the Anthropic SDK relies on the one your application provides for every request it sends. Whatever that propagator writes goes out: trace context in headers like `traceparent`, and baggage (key-value pairs in the `baggage` header) if it writes that too. Register the W3C trace context propagator by itself and the API receives the trace context with no baggage. The same mechanism explains a missing `traceparent`: if requests go out without it, register the W3C trace context propagator.